**Decision guide: which parts of "The 4D Framework" lesson should you do?**

"The 4D Framework" is a lesson in Claude Academy's course AI Fluency for Creative Work. It combines a 12-minute video with an exercise, and your route through it depends on whether you have taken the course AI Fluency: Framework and Foundations.

**If the framework is new to you,** watch the video. It examines each of the four AI Fluency competencies (Delegation, Description, Discernment, and Diligence) and demonstrates how they form the Two Nested Loops, an inner loop running inside the work and an outer loop running around it. The lesson's goals are that you can describe the four competencies, recognize both loops in action, and understand how this course uses them.

**If you finished AI Fluency: Framework and Foundations,** the video will be familiar, and skimming it is fine.

**In either case,** do the exercise. It is new and specific to creative practice, and it is recommended even for learners who skip the video, because the lessons that come next build directly on it. Its first part, "The Loops in Motion", follows Maya through six moments in the development of a mini-comic. You name the competency on display in each moment and then see how the inner and outer loops nest.

**Before moving on,** know what comes after. The next lesson applies the inner loop to your own practice. You will describe what you make, how you make it, and how you work, and then convert those descriptions into standards that you can evaluate against.